**Reviewing a pull request that prunes thinking blocks from our agent's history mid-loop. Anything to flag on the caching side?**

Flag the cache invalidation. Interleaved thinking means Claude reasons between tool calls, so the conversation holds more thinking blocks, placed among the tool results. Without it, Claude thinks once at the start of its turn. Since more blocks sit between the results, dropping or clearing one of them invalidates more of the cache.

The change deserves a second comment too. In a Messages API tool loop, you should send each response back whole, thinking blocks included, when you return the next result. On models with adaptive thinking, such as Claude Opus 5.6, interleaved thinking is on by default, so this can affect an agent whose authors never opted in to it.